**Worked example: preparing the planning slot of a review**

This example follows the pre-meeting template of Anthropic's Claude for Financial Advisors plugin for an imaginary household. All figures and dates are illustrative.

The template's proposed agenda runs 30–45 minutes. Planning opportunities gets 10 minutes, as does portfolio performance and positioning. The other four items get 5 minutes each: welcome and life updates, markets in plain English, open discussion items, and action items with the next meeting.

Suppose the portfolio platform reports drift against the household's assigned model, the custodian returns two positions with unrealized losses, and the CRM notes an income change. Three checklist lines under Planning Opportunities would then read:

```markdown
- [ ] Rebalance: equities 4 points above target, per the portfolio platform — for discussion
- [ ] Tax-loss harvesting: two positions with unrealized losses, per the custodian — for discussion
- [ ] Roth conversion: income change noted in the CRM — worth modelling
```

The plan snapshot follows, naming the planning platform and the date of the plan's last update. If that platform returned net worth of $2,000,000 from $2,400,000 in assets and $400,000 in liabilities, an 84.0% probability of success, and a goal named Travel at $20,000 starting 2030, those values are copied exactly. The template says they are never recomputed.

The tax snapshot comes last, from the estate platform and labelled with its tax year. It shows filing status, adjusted gross income (AGI), taxable income, federal and state tax, capital gains, dividends and deductions, plus federal and state brackets as the platform returned them.